Suppose a Model Context Protocol (MCP) client on specification 2026-07-28 has sent a request identified as `7` and is still waiting for the answer. A second request from that client cannot also use `7`, because duplicates among a sender's unanswered requests are prohibited. Omitting the value is not allowed either, and MCP departs from base JSON-RPC by forbidding `null`. The value in question is the request ID, whose permitted types are string and integer:

```typescript
id: string | number;
```